The inner `Content` in `b.Content.Content` is the list of files generated by code execution in the Anthropic Go SDK, and every item carries a `FileID`. Where to range over it depends on the block. A `BashCodeExecutionToolResultBlock` is read inside its `"bash_code_execution_result"` branch. A `CodeExecutionToolResultBlock` is read after the switch on `b.Content.Type`, a position that also gathers files from encrypted results.

```go
case anthropic.BashCodeExecutionToolResultBlock:
    if b.Content.Type == "bash_code_execution_result" {
        for _, output := range b.Content.Content {
            fileIDs = append(fileIDs, output.FileID)
        }
    }
case anthropic.CodeExecutionToolResultBlock:
    // switch b.Content.Type { ... } goes here
    for _, output := range b.Content.Content {
        fileIDs = append(fileIDs, output.FileID)
    }
```